Rejection and normal-price service have different financial outcomes when a refused Claude request is resent to another model with a credit token. If the API rejects that retry, the developer owes nothing for it. If the API serves it at the normal price, that price is final, with no credit applied afterward. Both outcomes are part of how fallback credit, a beta feature of Claude Platform, is billed.